Late in a debugging session, Mei sees an error thrown by the built-in `JSON.parse` while she steps through the Anthropic SDK for TypeScript. She had expected the code for incomplete JSON to handle her input, and she wants to know how it reached the standard parser unchanged.

The path lies in `parser.ts` of the SDK's vendored partial JSON parser. When the text is not truncated JSON, the functions `tokenize` and `unstrip` return `null` for it. That covers an unknown word or character outside a string, including a backslash, and a closing bracket that does not match the innermost open one. `partialParse` then passes the original text to `JSON.parse`, which throws.

So the error Mei sees concerns her input exactly as it was given, with no repair applied. She checks it for stray characters outside strings and for mismatched closing brackets.